**What users see about a Claude Code plugin**

Before a first release, the author of a Claude Code plugin completes the information shown to its users, and it goes in two places. One is a file at the plugin root named `README.md`. The other is the plugin's manifest, `plugin.json`, where four fields are set: `description`, `author`, `repository`, and `homepage`. The last of these has a format requirement, which is that its value has to parse as a URL.